**What else does PHP need before it can call Claude on Amazon Bedrock?**

*My AWS credentials are exported in the shell and `anthropic-ai/sdk` is installed. Missing anything? Also, which class do I use?*

You need one more package. The Anthropic PHP SDK's Bedrock client reads AWS credentials from the environment, and that step depends on the AWS SDK for PHP:

```bash
composer require aws/aws-sdk-php
```

The class is `MantleClient`, which lives in the `Anthropic\Bedrock` namespace and connects to the Messages-API Bedrock endpoint. Give it the AWS region through the named argument `awsRegion`:

```php
use Anthropic\Bedrock\MantleClient;

$client = new MantleClient(awsRegion: 'us-east-1');
```

The constructor call above contains no secrets, because the credentials come from the environment. When you start sending requests, remember that model IDs on this client begin with `anthropic.`, as in `anthropic.claude-opus-5-5`.